**Anthropic's Slack app and revocation notices**

Anthropic's Slack app is one way for Claude Desktop on third-party (3P) users to sign in to Slack, and Slack's own plugin for Claude uses it too. With this app, Slack notifies Anthropic when a user's sign-in is revoked or when a workspace removes the app. The notice names the workspace and the user. An organization avoids these notices by entering the client ID of its own Slack app in the connector's entry before users sign in.